Programmatic tool calling and async tools overlap only partly on the Claude Messages API. In programmatic tool calling, code that Claude wrote makes the tool call, and a call of that origin can't be async. The application therefore can't answer it with a running result (a `tool_result` with `status: "running"`) and follow up later. Programmatic tool calling is also one of the features that have limits in combination with async tools, together with the `thread` field, server tools, the MCP connector and server-side fallback. Async tools require Claude Opus 4.8 or a newer model.